# Troubleshooting Guide: Surprises After Updating to Claude Code 2.1.354

Match what you see in Claude Code, Anthropic's agentic coding tool, to the 2.1.354 change behind it.

**Your saved Opus 5.5 or Sonnet 5.5 pick now shows 5.6.** Picks saved to your account were moved to 5.6 (on Enterprise, once an admin allows it). Model IDs in settings were not touched. Run `/model claude-opus-5-5` to go back.

**Effort is at medium, or your auto-compact window is gone.** Opus 5.6 and Sonnet 5.6 begin at medium effort, and a level or window saved for 5.5 isn't carried forward. Use `/effort` or `/autocompact` to set it again.

**Shift+Up/Down doesn't set effort.** The shortcut was added in 2.1.354, and Apple Terminal uses Ctrl+X then = or - in its place. On clouds it covers the newest models only. It isn't available on the Claude apps gateway or on the Claude API with telemetry off.

**The to-do list is off.** `sonnet` and `opusplan` became Sonnet 5.6 in most Amazon Bedrock regions (was 4.5) and on Claude Platform on AWS (was 4.6), which turns the list off. `CLAUDE_CODE_ENABLE_TODO_TOOLS=1` keeps it.

**A Bedrock session starts in auto mode.** This applies to terminal and VS Code sessions moved to Sonnet 5.6 when no mode is set. Set `disableAutoMode` to `"disable"` to prevent it.

**A start-up warning mentions `MEMORY.md`.** Auto memory's file is over its load limit of 200 lines or 25KB. `/status` shows a line about it as well.

**A notice appears when you resume in a terminal.** The conversation is still open in the desktop app or another terminal, and the two can't see each other's work.